While wiring up an integration late one evening, Tomás found a flaw in an official Model Context Protocol (MCP) SDK that looked exploitable. He already had the repository's new-issue form open, with a reproduction half typed into it.

He should close that form. Security issues in MCP must not be reported in public issues, discussions or pull requests, so a public pull request that describes and fixes the flaw is also the wrong route. The correct channel is a private advisory on the affected repository, opened at this address:

```
github.com/modelcontextprotocol/<repo>/security/advisories/new
```

Tomás replaces `<repo>` with the name of the repository where the flaw lives and files his reproduction there. If he cannot tell which repository is affected, he can ask the MCP Security Interest Group in `#security-ig` before filing.